**How do I install the Anthropic Rust SDK so it supports OpenTelemetry?**

*I figured a plain `cargo add anthropic` was the setup command for tracing too. Am I missing a flag?*

Yes. For OpenTelemetry, install the Anthropic Rust SDK with its `opentelemetry-0_33` Cargo feature:

```bash
cargo add anthropic --features opentelemetry-0_33
```

If your application doesn't use the OpenTelemetry SDK yet, add three crates as well. They include `opentelemetry-stdout`, the console exporter that prints spans:

```bash
cargo add opentelemetry@0.33 opentelemetry_sdk@0.33 opentelemetry-stdout@0.33
```

Copy the names carefully, because `opentelemetry_sdk` has an underscore and `opentelemetry-stdout` has a hyphen. All three crates are added at 0.33, since their version has to match the one in the feature's name.